**Q: My understanding is that slides Claude adds in Google Slides reuse the deck's existing look instead of some generic template. Correct?**

Correct. With the Claude for Google Workspace add-on, in public beta as of October 6, 2026, Claude can build new slides in Google Slides from your deck's own layouts and themes, so the additions match the rest of the presentation. Afterward, Claude can check its own work. It can flag elements that overlap each other, elements that run off the edge of the slide, and text that is hard to read.